**Placing and writing an async helper in anthropic-sdk-python**

Some helpers in the Anthropic Python SDK work only asynchronously. Such a helper belongs solely on the `Async*` resource, with no sync counterpart that casts the client; `AsyncWork.worker` is the example. Async helpers also need to run under whichever event loop the client supports, which rules out direct `asyncio` calls and blocking `pathlib` I/O. They are written with `anyio` instead, using tools such as `anyio.to_thread.run_sync` and `anyio.Path`.